Claude Duet for Mac has two sign-in situations where the answer is to use the web version at claude.ai/duet. One is a Mac that uses Reduced Security on macOS 27 and can't sign in. The other is an organization that requires a specific browser for single sign-on, because sign-in may not finish inside the app. For that single sign-on case, claude.ai/duet is the route for now.